`effort` sits inside the `model` object of an agent in Claude Managed Agents (beta), where an agent is a reusable, versioned configuration of model, system prompt and tools. The field chooses the agent's effort level and can be written in two ways. One is a level string: `low`, `medium`, `high`, `xhigh`, or `max`. The other is an object that wraps the level, such as `{"type": "high"}`. Because the field belongs to the object form of `model`, the model ID moves into the `id` key next to it:

```json
{"id": "claude-opus-5-6", "effort": "high"}
```